Before letting her team adopt a new deployment helper, a platform lead named Aisha asks where its advice comes from. She wants to know what stands behind its architecture suggestions, its prices and the infrastructure code it writes.

For the Deploy on AWS plugin in the Claude plugin marketplace, the answer is three MCP servers, the components that power the plugin, each with its own job:

- `awsknowledge` handles architecture validation and AWS documentation.
- `awspricing` performs real-time cost calculations.
- `awsiac` supplies infrastructure-as-code best practices.

These match Aisha's three questions. Architecture is validated through `awsknowledge`. Costs are calculated in real time through `awspricing`. Best practices for infrastructure as code, which the plugin generates as CDK or CloudFormation, come from `awsiac`.